**I heard `xhigh` is the recommended effort for coding on Claude Opus 4.7, so I assume the API uses it automatically?**

The recommendation is right, but it isn't automatic. On both Claude Opus 4.7 and Claude Opus 4.8, `xhigh` is the starting level for coding and agentic use cases, while the API default is `high`. A Messages API request that leaves effort out runs at `high`.

To get `xhigh`, set `effort` explicitly inside `output_config`. The value you pass overrides the default:

```json
{
  "model": "claude-opus-4-7",
  "max_tokens": 64000,
  "output_config": {"effort": "xhigh"}
}
```

The large `max_tokens` gives the model room to think and act at that level, and 64k tokens is a reasonable starting value.